Avoiding network transfer costs is the reason Anthropic suggests `us-east-2` for one setting on Claude Platform on AWS. The value is optional, and whichever region is chosen stays fixed afterward. The setting is the **AWS region** of the workspace used for the Enterprise Frontier Safeguards beta, which should be newly created for this purpose regardless of how many workspaces already exist.